**What's the idiomatic way to have Claude's Java SDK return an instance of my own class? And which types do the params and response become?**

Pass the class to `outputConfig()` on the `MessageCreateParams` builder. That turns on structured outputs, meaning Claude replies with JSON that follows a schema, here derived from your class. After that call the builder produces a `StructuredMessageCreateParams<T>`, and `client.messages().create(params)` returns a `StructuredMessage<T>`, where `T` is your class.

```java
static class ContactInfo {
    public String name;
    public String email;
}

void main() throws Exception {
    AnthropicClient client = AnthropicOkHttpClient.fromEnv();

    StructuredMessageCreateParams<ContactInfo> params = MessageCreateParams.builder()
        .model(Model.CLAUDE_OPUS_5_6)
        .maxTokens(1024)
        .addUserMessage("Extract the contact: John Smith (john@example.com)")
        .outputConfig(ContactInfo.class)
        .build();

    StructuredMessage<ContactInfo> response = client.messages().create(params);
}
```

Keep `ContactInfo` either top-level or a `static` nested class, as shown.